**Q: I run a small analytics team and like reading how bigger companies decide which AI ideas to pursue. What's Cox Automotive's philosophy?**

Chief Data Officer Ben Flusberg summed it up in Anthropic's case study on Cox Automotive's use of Claude: "Driving value for our customers and for consumers is our North Star. We seek ways to improve processes using data and AI, and then we prove it out through rapid prototyping." The guiding goal is therefore value for customers and consumers, and ideas are tested through quick prototypes. The case study says this focused experimentation allows Cox Automotive to move from successful pilots to broader implementations.